A newsletter tool's agent drafts issues with built-in file tools, pulls links through an MCP server and calls one custom formatting tool. The developer wants the server to judge only the file writes at first, then widen the scope later.

Claude Managed Agents accepts the `auto` policy, under which the server evaluates each call, anywhere a `permission_policy` is accepted: a toolset's `default_config`, an individual `configs` entry, or a custom tool. It works on both `agent_toolset_20260401` and `mcp_toolset`. The narrow start is one entry:

```json
{
  "type": "agent_toolset_20260401",
  "configs": [
    { "name": "write", "permission_policy": { "type": "auto" } },
    { "name": "web_fetch", "enabled": false },
    { "name": "web_search", "enabled": false }
  ]
}
```

Moving the policy into `default_config` later covers the whole toolset. The `mcp_toolset` should stay at its `always_ask` default unless the user asks for fewer approvals, because `auto` there lets calls to a third-party service run with no one reviewing them.